`eager_input_streaming` has three possible states on a user-defined Claude API tool, since the field is optional:

- `true`: fine-grained streaming, in which input is sent as generated, unbuffered and possibly invalid as JSON.
- `false`, set explicitly: buffered streaming, in which the API buffers and validates each parameter value before sending it.
- Unset: buffered streaming, with one exception. A request carrying the `fine-grained-tool-streaming-2025-05-14` beta header switches these tools to fine-grained streaming.

The header affects only the unset state, so an explicit `false` holds even when the header is sent.